Governance, compliance posture, financial controls and strategic narrative all come under examination once a startup grows large enough, not only what its product can do. The examiners are public investors, analysts, regulators, enterprise procurement teams and acquirers, and they press harder and doubt more because more is at stake. Anthropic describes this external scrutiny as a feature of the Scale stage in its guide "The Founder's Playbook: Building an AI-Native Startup."